**Threshold or on demand? I keep seeing both words around compaction for the Claude SDK tool runner and can't tell them apart.**

They differ in what triggers the compaction, which is how the beta tool runner shortens a long conversation's history. With compaction at a token threshold, the API summarizes the conversation once it reaches a token count that you can set. With compaction on demand, your code decides the moment by calling a helper on the runner.

Pick one kind per runner. Threshold compaction is configured by a `compact_20260112` entry in the runner's `context_management` parameter, and as long as that entry is there, the runner can't compact on demand. If you want to choose the moment yourself, leave that entry out.